**Q: I copied the `situate_context` helper from the Claude Cookbook's contextual retrieval notebook. What do I pass in, and where's the text that comes back?**

Pass two strings: the full content of a document and the content of one chunk from it. In "Enhancing RAG with Contextual Retrieval" (published September 13, 2024), this standalone Python function returns the whole Messages API response, so the situating context, a short description of where the chunk fits in its document, is read from `response.content[0].text`.

```python
def situate_context(doc, chunk):
    return client.messages.create(
        model=MODEL_NAME,
        max_tokens=1024,
        temperature=0.0,
        messages=[{"role": "user", "content": [
            {"type": "text",
             "text": DOCUMENT_CONTEXT_PROMPT.format(doc_content=doc),
             "cache_control": {"type": "ephemeral"}},
            {"type": "text",
             "text": CHUNK_CONTEXT_PROMPT.format(chunk_content=chunk)},
        ]}],
    )

response = situate_context(doc_content, chunk_content)
print(response.content[0].text)
```

The two prompt constants are templates that wrap the document and the chunk, `client` is an Anthropic client, and `MODEL_NAME` holds the Claude model.